An agent harness, as Anthropic defined it in an April 2026 article on agent harness design, is the software scaffolding around a model. It consists of the loop, tools, context management and guardrails "that turn raw intelligence into a working agent." The article also defined the related practice, agent harness design, as deciding what belongs in that scaffolding and, as models improve, what can be taken out of it.